An instructor preparing a workshop on agents for on-call work wants two kinds of material: something students can step through in a notebook and something they can launch as a whole application. He wonders why the error-triage sample is no longer stored beside the notebooks he has collected.

Anthropic sorts these examples by form. The Sentry × Claude Managed Agents example, built on Anthropic's hosted runtime for stateful, tool-using agents, is a runnable app rather than a notebook, and runnable apps belong in anthropics/claude-quickstarts. That is the reason it was moved there, to `managed-agents/sentry`. The anthropics/claude-cookbooks repository keeps the notebook demos.

For his workshop, he takes the app from claude-quickstarts and the notebook from claude-cookbooks. `sre_incident_responder.ipynb` remains among the cookbook demos: in it, a pager alert starts a session, and the agent investigates and opens a PR.